**I'm new to the Claude API's organization endpoints. I have the ID of one RBAC Role and want to look it up. Am I right that I have to list every role in the organization and search through them myself?**

No, there is an endpoint for exactly that lookup. Get RBAC Role, one of the Claude API's beta organization endpoints, retrieves a single RBAC Role by its ID:

```
GET /v1/organizations/rbac_roles/{rbac_role_id}
```

Put the role's ID in the path where the `{rbac_role_id}` placeholder appears. Listing roles is the job of a different endpoint, List RBAC Roles at `GET /v1/organizations/rbac_roles`, which covers the RBAC Roles in the organization. With an ID already in hand, call Get RBAC Role directly.